With a sprained wrist in a brace, a novelist finds typing on a laptop slow and wants to discuss a chapter with Claude by speaking. Claude's voice mode, which carries on a conversation aloud, works on the web and in Claude Desktop on all plans. The novelist logs in to the Claude account, starts a new chat, and selects the sound wave symbol in the lower right corner of the chat window. Once the novelist starts talking, the spoken prompt appears automatically in the chat input. When the prompt is finished, Claude responds and the conversation continues. There is no need to reactivate anything between turns, because Claude remains in voice mode until the novelist clicks the "Stop" button, which is also in the lower right corner of the chat window.